`marketing-campaigns` is a merchant flow in anthropics/commerce-agents whose read and write tools are `get_campaign_performance`, `get_listing` and `stage_campaign`. According to the `/add-commerce-flow` command of the commerce-builder Claude Code plugin, its starter eval cases should pin two behaviors first: a campaign is staged and never launched, and performance claims follow a campaign read.